A development director at a children's charity already uses AI for small chores. She wonders whether it can help with larger work, such as preparing to approach a funder.

Two organizations on Anthropic's Claude for Nonprofits page describe using the nonprofit skills, Claude's ready-made skills for nonprofit work. StriveTogether called them a helpful administrative tool. It said they help it find funding opportunities, connect a funder's goals to its programmatic work, and pull relationship history from its CRM, leaving its team more time to strengthen relationships. Start Early said Claude first helped staff save time on tasks like formatting. It said the nonprofit skills take that further, "offering a vision of how AI can support whole workflows instead of single tasks," which gives its teams a strong starting point.